The `anthropic-user-profile-id` header carries the user profile ID on the whole-application path for Enterprise Frontier Safeguards (EFS) on Claude Platform, where one profile covers an entire application. Include the header on every request, and send those requests through the workspace with EFS on. With a placeholder standing in for your ID, the header looks like this:

```
anthropic-user-profile-id: <user profile ID>
```